**Q: My nightly `claude -p` job left a "Claude Code could not save" line on stderr. Can I still resume that session and get everything back?**

Possibly not all of it. That line after a non-interactive `claude -p` run means the disk is full or your disk quota is used up, so Claude Code couldn't save everything from the run. For the session transcript, the saved record of the conversation, it looks like this:

```text
Error: Claude Code could not save all of this session's transcript under /Users/you/.claude because the disk is full (ENOSPC). If you resume this session, part of the conversation may be missing. Free up space on that disk before the next run.
```

With an incomplete transcript, a resumed session may lack part of the conversation.